**Q: Got a prompt I can paste for webinar-to-content in Claude Cowork?**

With the webinar's transcript and slides in your working folder (the folder on your machine that you gave Claude access to in the Claude desktop app), paste this:

```
Draft a blog post, a LinkedIn thread, and three short social posts from this webinar. Match the voice of our recent HubSpot posts, and lead each piece with the strongest point from the talk rather than a recap of the agenda.
```

The prompt names each format, points Claude to your published posts through the HubSpot connector for voice, and asks every piece to open on the talk's best point. It works with or without the Marketing plugin.